"Delegate the approach" is one of Anthropic's suggested ways to work with Claude Fable 5 in Claude Cowork. The user provides the material and describes the desired outcome, without specifying how to get there. Anthropic's example prompt reads: "Here is last quarter's customer feedback. Find out why cancellations rose and what we should change." According to Anthropic, Claude Fable 5 reads everything, picks an approach, and checks its conclusion against the feedback before bringing it to the user.